"The Approach" and "Why It Matters" are two entries on the Core Idea page of the Problem Ideation Document, which the Intuition Pumps skill in Anthropic's bio-research plugin asks Claude to write. The Approach says how the question will be answered and must classify the project as perturbation, measurement or computation, and as logic or technology. Why It Matters states potential impact, expressed either as generality × learning or as technology development.